Bundled scripts in an Agent Skill are the `*.py`, `*.sh` and `*.js` files found in the Skill's directory. Enterprise vetting rates them High concern because they run with full environment access. Ahead of deployment, the reviewer should execute each one in a sandboxed environment, then confirm that its behavior fits the Skill's stated purpose and that its outputs align with the Skill's description.